**Code review: a weekly axt-verify job for a parent organization**

The script under review runs `axt-verify`, Anthropic's verifier for the Access Transparency transparency log (beta on Claude Platform), once a week with a parent-organization key. `CHILD_ORGS` is filled from Activity Feed responses.

```bash
for org in $CHILD_ORGS; do
  axt-verify --org "$org" --state /var/lib/axt-verify/shared.state run
done
```

**Source of the UUIDs.** The tool derives each log's origin string from `--org` and refuses any signed checkpoint with a different origin line. That value should not come from the Compliance API responses being verified. Take each child UUID from the Claude Console.

**Shared state file.** One copy per child organization is correct, but each needs a `--state` file of its own:

```bash
export ANTHROPIC_COMPLIANCE_ACCESS_KEY="<your Compliance Access Key>"
for org in $CHILD_ORGS; do
  axt-verify --org "$org" --state "/var/lib/axt-verify/$org.state" run
done
```

**Credential.** The original never sets the Compliance Access Key. The job's environment must supply `ANTHROPIC_COMPLIANCE_ACCESS_KEY`, as the tool reads the key from nowhere else.

**Schedule.** Weekly is too sparse. Run it daily at minimum; hourly is reasonable.

**Late events.** The author asked whether to add logic for delayed delivery. None is needed. Each run backs up 7 days by `created_at` from the newest event the prior run read, which exceeds the feed's 2-business-day delivery time. `--overlap` adjusts that span if required.

**Monitoring.** Alerting on exit status alone misses one case. An event served without `transparency_log_leaf_index` is reported as not logged, and the run does not fail on it. That is expected only for periods when the organization is not enrolled in Access Transparency and for events recorded before its log was created. Add a review of the not-logged list from the summary or the `--json` output.